**From 2 days to 5 hours per API endpoint**

Five hours replaced 2 days as the time Money Forward needed to implement an API endpoint, and Anthropic's case study puts the reduction at 70%. Planning architecture, reviewing output and making judgment calls became the developers' work, as they directed code instead of writing it. Roughly 80% of the implementation code came from Claude Code. These results belong to Money Forward's Public API Initiative.